A Safety Case, in Enterprise Frontier Safeguards (beta), is Anthropic's request that your team investigate a set of messages, and once it closes it never returns to open. Your team can answer it by writing a response file, a JSON report of its findings, to the `review-responses/` prefix of your Case bucket. Anthropic ignores any such file written after the Safety Case has closed. That path is for Amazon S3; in a Google Cloud Storage bucket set up with the Terraform file from the Claude Console, it starts with a folder named after your Anthropic organization ID.